A display glitch in Claude Code on an uncommon terminal or an unusual setup is worth reporting along with the terminal emulator's name and its version. The report can be filed as an issue at https://github.com/anthropics/claude-code/issues, the claude-code GitHub repo, or sent from within the session using `/feedback`. Such glitches are possible in fullscreen rendering, which is still a research preview and has been tested on common terminal emulators.